# Decision guide: choosing the filters of a TRES rollup rule

A TRES Finance rollup rule decides which sub-transactions are merged into one entry per interval. These questions follow the guidance of the tres-rollup-rules skill in the TRES Finance plugin for Claude Code.

**Which way do the funds move?** Set `balanceFactor` to `INFLOW` (+1) for incoming activity or `OUTFLOW` (-1) for outgoing activity. Like `interval` (`DAY` or `MONTH`) and `platform` (uppercase, such as `SOLANA` or `BITCOIN`), it is a GraphQL enum and is not quoted in the query.

**How should fees be treated?** Choose `INCLUDE` to claim transactions together with their fees, `EXCLUDE` to claim transactions without fees, or `ONLY` to claim nothing but the fee sub-transactions. `ONLY` selects both GAS and FEE.

**Is it a gas or fee rollup?** If so, use `fees: ONLY` by itself and leave `subtxType` null. Setting `subtxType: GAS` on top adds nothing useful and wrongly excludes the FEE sub-transactions.

**Should the rule cover one kind of action?** The optional `subtxType` accepts a `FinancialAction` value, for instance `REWARD`, `NATIVE_TRANSFER` or `TOKEN_TRANSFER`.

**Is the rule limited to a counterparty?** Direction settles which field is allowed. The TRES Finance server accepts `senderIdentifier` on INFLOW rules only and `recipientIdentifier` on OUTFLOW rules only, since an outflow's sender is always the user's wallet and an inflow's recipient is too. Each identifier also excludes its prefix counterpart: a rule holds `senderIdentifier` or `originalSenderPrefix` but not both, and the same applies to `recipientIdentifier` and `originalRecipientPrefix`.